"Quiz on Claude Cowork" is the only quiz in the Claude Academy course "Introduction to Claude Cowork", where it is labeled "Quiz 1 of 1". Claude Academy lists it at 8 minutes. It sits in the course's "Check your understanding" section, comes after the lesson "Wrap up and next steps", and is followed by the completion badge.